**A second Anthropic organization asks to reuse your project**

Before agreeing to host another Anthropic organization's Enterprise Frontier Safeguards (EFS, beta) bucket in the same Google Cloud project, consider who could then open its contents. Download access spans all the project's buckets, and Transcripts and Safety Case files are readable to whoever downloads them, since they have no seal. That access comes with the Viewer role on the project. Modifying or deleting objects comes on top with Editor or Owner. Share the project only when this is acceptable.